Lusha, whose plugin lets Claude find and enrich B2B contacts and companies, states in its Claude marketplace listing that it is independently audited for SOC 2 Type II, ISO 27001, ISO 27701 and ISO 42001. The listing further describes Lusha as GDPR certified and CCPA validated. These are Lusha's own statements about its audits and compliance.